A projected `serviceAccountToken` volume gives Google Kubernetes Engine (GKE) pods a second route to the Claude API through Workload Identity Federation (WIF). Pods on this route rely on the cluster's own OpenID Connect (OIDC) issuer, `https://container.googleapis.com/v1/projects/PROJECT/locations/REGION/clusters/CLUSTER`, and no Kubernetes service account has to be bound to a Google service account. The issuer is specific to the cluster and replaces `accounts.google.com`, so setup follows the Kubernetes WIF pattern.